**Change ticket: move the nightly GitHub Actions workflow off its Claude API key**

*Goal.* Authenticate the workflow with Workload Identity Federation, in which the Anthropic SDK exchanges a JWT from an identity provider for a short-lived access token. For CI workflows on GitHub Actions, that JWT is the Actions OIDC token. No downtime is planned.

*Stage 1: add federation.* Create the issuer, service account and federation rule, then confirm that the rule matches the workflow's token. `ANTHROPIC_API_KEY` stays in the CI secrets.

*Stage 2: observe.* Add this CLI command as a step inside the job:

```bash
ant auth status
```

Expected result: the API key is reported as the winning source. That outcome is correct for now, because the key ranks above the federation tiers in the SDK's credential precedence.

*Stage 3: cut over.* Unset `ANTHROPIC_API_KEY` wherever it is injected, covering CI secrets, any container environment and shell profiles. Run the command again. Expected result: the federation source wins.

*Stage 4: clean up.* After the workflow is running on the federated token, delete the key at `platform.claude.com/keys/api-keys` in the Claude Console.

*Main risk.* One missed copy of the variable makes the SDK keep using the key silently, so a passing job proves nothing about the cutover. The stage 3 check, or the SDK debug logs, must be reviewed before stage 4.

*Follow-up tickets.* The same stages fit our other services, with a different JWT source for each: AWS STS web identity tokens, Google-signed identity tokens from the Google Cloud metadata server, Microsoft Entra ID Managed Identity (IMDS), and Okta service applications using the client-credentials flow.